**Team policy keeps implicit usings off. What do we add so Anthropic SDK samples still build?**

Sample code for the Anthropic C# SDK assumes the project file contains this setting, which `dotnet new console` turns on:

```xml
<ImplicitUsings>enable</ImplicitUsings>
```

With that line absent from your `.csproj`, write the `System` imports yourself. Four namespaces are the ones to check:

```csharp
using System.Linq;
using System.Collections.Generic;
using System.Threading.Tasks;
using System.IO;
```

Include only those that a given file needs. As an example, reading Claude's text with `response.Content.Select(b => b.Value).OfType<TextBlock>()` calls for `System.Linq`. These lines go alongside the SDK's own imports, such as `using Anthropic;` and `using Anthropic.Models.Messages;`.